**Runbook: keep the fallback credit token or throw it away**

Use this runbook when a retry carrying a fallback credit token fails. Fallback credit is a Claude Platform beta (header `fallback-credit-2026-07-01`) on models such as claude-fable-5-2 and claude-opus-5-6. A refusal can include a token, and a retry on a fallback model redeems it for a cache credit.

**Step 1: find out who rejected the request.** All token errors begin with `fallback_credit_token:`, and they are 400 `invalid_request_error` responses unless documented otherwise. One exception is `redemption temporarily unavailable`, a 529 `overloaded_error`. A 400 that lacks the prefix comes from the fallback model's own validation.

**Step 2: match the text after the prefix.**

| Message | Meaning | Token |
|---|---|---|
| `{fields} must be omitted from the retry to redeem the token` | The fallback model doesn't accept settings that the refused request used. | Keep it. Delete the listed fields and resend. |
| ``is not valid for model `{model}` `` | The retry's model isn't a permitted fallback for this refusal. | Keep it and change to a permitted model, or drop it. |
| `has expired; retry without it` | More than 5 minutes have passed. | Drop it. |

**Step 3: watch for the dead end.** A retry has two forms: the original body resent, or the body with the refusal's partial response appended as an assistant message. When server tools ran and the request also set an output format or forced a tool, both forms are rejected and the token can't be redeemed. Discard it. Going ahead without the token runs those server tools again and bills them again, so pass the cost or the error on to your caller.